**I assumed I could read the webhook signing secret from a Terraform output after applying `anthropic_beta_organization_webhook`. Can't I?**

No. In the Anthropic Terraform provider, the signing secret is not an attribute of `anthropic_beta_organization_webhook`, so Terraform never stores it and there is nothing to output. Once the endpoint exists, you regenerate the secret through the API, putting the resource's `id` in the path:

```
POST /v1/organizations/webhooks/{webhook_endpoint_id}/regenerate_signing_secret
```

That call returns the secret's value. Store it yourself, because that stored value is what your receiver relies on to verify the signed requests sent to the endpoint.